Teams that want to trigger, automate and orchestrate enterprise workflows while working in Claude have a marketplace option built for that job. The route it uses is ServiceNow Action Fabric, through which a user connects to ServiceNow directly in Claude. In the Claude marketplace, this connector appears under the name ServiceNow.